**Q: Someone told me the bio-research plugin discourages building a project around a technique. True?**

No. Fixing the tool is one of the four common strategic choices in the Parameter Fixation Strategy reference of Anthropic's bio-research plugin. The reference says it is good if you are developing or mastering a technology. In this arrangement the tool stays fixed while the system and the question float, which enables finding the best applications and comparing across systems. The example given is a methods developer: "I'm building a new microscopy method; I'll find the most impactful uses". What the reference does warn against is fixing too many parameters at the outset, such as system, method and application together.